Devin left Claude refactoring a billing module on his laptop, went for coffee, and came back to find the work paused behind a card. His teammate, connected to a remote build server, saw the same words, yet her work carried on. Both use Claude Desktop on an LLM gateway in Auto mode, where the model provider normally reviews Claude's actions. In their sessions, Claude Code's built-in safety check took over the review.

A Code session on the device shows a card titled **Auto mode switched to its built-in safety check for this session**, and the turn waits until the user selects **Continue**. Devin needs to select it to resume. A Code session on an SSH host, a task, and a scheduled task in Code show the same words as a notice, and the turn continues. The built-in check is temporary and ends for all organizations on February 16, 2027.